Your Anthropic account team was the starting point, as of October 20, 2026, for receiving events about safety enforcement on end customers. Those customers are identified on the Claude API by user profiles, and two event types covered them: the start of a restriction or ban on a profile, and its end. After requesting access, an organization registered its webhook endpoints through `/v1/organizations/webhooks`, sending the `webhooks-2026-10-07` beta header. The feature is organization webhooks, a beta in the Admin API.